Tomasz manages a fleet of laptops and pushes the settings for Claude Desktop on third-party (3P) through MDM. Several engineers ask whether Claude can operate inside their everyday browser, and he looks for a way to enable it.

That capability is Claude in Chrome, Anthropic's browser extension, and his setup doesn't qualify. In Claude Desktop on 3P, Claude in Chrome is available only to organizations managed from the Enterprise Admin Console. The extension depends on the work-account sign-in to Claude Desktop, and only those organizations use that sign-in.

For configuration that comes from MDM, a local file, or a bootstrap server, the built-in browser is the option to use. It is off by default, so Tomasz sets `builtinBrowserEnabled` to `true` in his managed configuration and allows `releases.claude.com` through the firewall. The browser turns on after Claude Desktop restarts.